**Ending on the clock or on the count**

Samuel has a one-minute slot in a build pipeline to exercise a Model Context Protocol (MCP) server, and he also wants no more than 500 calls made. He isn't sure which limit should rule.

MCP Inspector load testing lets him set both:

```bash
mcp-inspector --cli <server> --method tools/call --tool-name search \
  --tool-arg query=mcp --load --load-duration 45 --load-requests 500
```

`--load-duration <sec>` stops *starting* calls after that many seconds. Calls already in flight still finish, so the run can last longer than the number given, which is why Samuel picks 45 and not 60. `--load-requests <n>` stops after that many calls have been started. With both flags present, whichever limit is reached first ends the run. When `--load-requests` is not set, the duration defaults to `10` seconds.